Five years forward from the last historical year is the typical projection period of a three-statement model template. In the column headers, a fiscal year label ending in A, such as FY2024A, marks a historical period, while one ending in E, such as FY2025E, marks a projected period. Claude is asked to confirm this notation and to check that the two kinds of columns are clearly kept apart. Both the 5-year figure and the checks come from Anthropic's 3-statement-model skill in the anthropics/financial-services repository.